**A conversation about changing `effort`**

Two engineers are improving a Claude-powered app with `/claude-api hillclimb`, a loop that makes one change per round and re-runs a fixed eval. This round tries a different `effort` setting.

**Dana:** It's a single parameter. Start the run.

**Luis:** One case first. `effort` is a config-surface lever, like a model parameter or a tool config: the server validates it at create or call time. A prompt edit wouldn't need this premise probe, but a config change does.

**Dana:** What are we checking?

**Luis:** That the setting is accepted, and that it's echoed back if the response exposes it. A loud validation error would be the cheap result. The costly one is a runner that turns the config error into retries or scores of zero and then carries on through the entire set.

**Dana:** It passed. Now?

**Luis:** The runner prints its resolved scope: case count × reps × model × estimated cost. We hold that up against the plan we approved, and if the case count differs, we stop.

**Dana:** It matches. That's two checks.

**Luis:** There are three gates. The last is a canary case, for passes that are unattended or expensive. None of them spends more than one case, while a full pass spends all of them.

**Dana:** Could we save money by running only the cases that failed last time?

**Luis:** No. Each round runs every case at the rep count we chose. That is what lets us compare this score directly with any other score in the history.